**Picking up a conversation on another device**

Devon, a wedding photographer, starts drafting a client proposal with Claude on his studio computer. He has to leave for a venue visit before it is finished, so he copies the whole exchange into an email to himself in order to read it on his phone.

The copying is unnecessary. Claude, Anthropic's AI assistant, can be accessed through web, desktop, and mobile apps, and conversations sync across devices. A conversation that Devon begins in the desktop app is there when he opens the Claude mobile app at the venue, so he can continue it from his phone. The same holds in the other direction: ideas he talks through on mobile are waiting for him on the web or in the desktop app when he returns to the studio.